**Added a fourth repo in Claude Ship for PR Steward. No dialog appeared, so nothing's running on it yet, correct?**

Not quite. The dialog asking what Claude does on a repository opens only when the **Repositories** table on the Claude Ship page is empty. With other repositories already listed, you see no prompt, and the newly added one is configured by default for Code Review at every push. Code Review is billed.

If you added the repository only for PR Steward and don't want that default, change when reviews run for it, or turn Code Review off for that repository.